**Why do my own messages appear twice in my Claude Managed Agents transcript view, while a `user.interrupt` I sent earlier never appeared at all?**

The duplicates come from echoing. The event stream sends back user-sent events: `user.message`, `user.interrupt`, `user.tool_confirmation`, `user.tool_result`, `user.custom_tool_result` and `user.define_outcome`. If you render a message when you send it and again when the echo arrives, it shows twice, so render it from one place only.

The missing interrupt may be one of two exceptions to echoing. A `user.interrupt` sent while the session is paused at its budget is accepted, ignored and never appears. The other exception is a `user.tool_confirmation` for a call that closed first, which is not echoed either. Check whether your session was paused at its budget when you interrupted.